`client.beta.vaults.credentials.create` is the SDK method that stores a credential in a Claude Managed Agents vault, and vaults are where MCP authentication lives. The agent's `mcp_servers` array holds no authentication: each entry consists of `{type, name, url}` and nothing more. A stored credential reaches a session when the vault is attached through the session's `vault_ids`. The server declaration therefore sits on the agent, and the secret sits in a vault linked to the session.